Two services at a catering company both use Claude. The event-logistics agent runs on Managed Agents and handles very long sessions with no extra setup. The menu-consultation chat calls the Messages API directly, and its history simply keeps growing. The developer who inherited both wonders why only one trims itself.

The answer is that compaction, the summarizing of older conversation content, is enabled differently per product. On Managed Agents it is always on and compacts the session's conversation history to fit the context window. On the Messages API, threshold compaction is an opt-in beta: it happens only when the request carries a `compact_20260112` edit. To give the menu chat automatic summaries, she sends the beta header `compact-2026-01-12` and adds this Python argument:

```python
context_management={"edits": [{"type": "compact_20260112"}]}
```

Without a custom trigger, compaction then starts at 150,000 input tokens.